**Q: How do I give Claude access to our repos and services in a Slack channel from a script? I keep seeing the word "Bundle."**

A Claude Tag Bundle is a named set of access to your tools, used by Claude Tag (Claude working in Slack). With the Claude Tag API, a beta for Claude Enterprise organizations, you attach a Bundle to either a Slack channel or a Slack workspace.

The same API also edits the Bundle itself. It can change the Bundle's:

- Instructions
- GitHub repositories
- Loaded plugins
- Service credentials
- Allowed or blocked domains

For your goal, the script would set the repositories and service credentials on a Bundle and attach that Bundle to the channel.